Two strings sit in the config of a veterinary-clinic scheduling product: the ID of a coding agent and the ID of the cloud environment it works in. The developer wonders whether each new run has to repeat the agent's name, model and system prompt.

It doesn't. Agents in Claude Managed Agents are persistent: they are created once and referenced by ID. In the Anthropic Rust SDK, the parameters for a session (a run of the agent) point at the existing agent and environment:

```rust
use anthropic::types::beta::sessions::SessionCreateParams;

let params = SessionCreateParams::builder()
    .agent(&agent_id)
    .environment_id(&environment_id)
    .build();
```

Note the two names: the agent's ID goes to `.agent(...)`, and the environment's ID goes to `.environment_id(...)`. The finished value is passed to the beta method `client.beta().sessions().create(params).await?`. The recommended way to define the agent and environment is as version-controlled files synced with `ant apply`; creating them in code belongs in setup, with the IDs stored.